**My agent needs to reach our build server, but the environment has limited networking**

*I set up a cloud environment for Claude Managed Agents in Rust with `BetaLimitedNetworkParams::new()`. How do I let a couple of specific hosts through?*

Chain `.allowed_hosts([...])` onto that same value and list the hosts the agent needs inside the brackets. Then pass the result into the cloud config:

```rust
use anthropic::types::beta::environments::{
    BetaCloudConfigParams, BetaLimitedNetworkParams, EnvironmentCreateParams,
};

let network = BetaLimitedNetworkParams::new()
    .allowed_hosts([/* the hosts your agent needs */]);
let params = EnvironmentCreateParams::new("my-dev-env")
    .config(BetaCloudConfigParams::new().networking(network));
let environment_id = client.beta().environments().create(params).await?.id;
```

The list is part of the environment's networking settings, so you supply it in the params for the beta `client.beta().environments().create(...)` call.